Gathering batch IDs from Claude's Message Batches API (asynchronous processing of Messages API requests) in Go takes two steps: loop through the batches, then look for a failure. The loop body reads each batch with `iter.Current()` while `iter.Next()` keeps it going. The error check sits below the closing brace, where `iter.Err()` is tested against nil. This is the pattern for the iterator from `client.Messages.Batches.ListAutoPaging`.

```go
iter := client.Messages.Batches.ListAutoPaging(ctx, anthropic.MessageBatchListParams{Limit: anthropic.Int(20)})
for iter.Next() {
    fmt.Println("batch:", iter.Current().ID)
}
if err := iter.Err(); err != nil {
    log.Fatal(err)
}
```